**Replies that never reach the customer's phone**

A developer at a bicycle repair shop runs a texting assistant. Customers only see what goes out through a `send_text_to_user` function. Now and then Claude writes a friendly reply as ordinary text, the code finds nothing to send, and the customer hears silence. His workaround has been to catch stray text and forward it by hand.

An application that should always call a tool and never produce a non-tool response fits the Claude API setting `tool_choice={"type": "any"}`. Claude then has to use one of the supplied tools on the request, so conversational replies travel through `send_text_to_user`.

This forced setting works on Claude Haiku 5.5 (`claude-haiku-5-5`). On Claude Opus 5.5, Claude Sonnet 5.5, and Claude Fable 5.1 it returns a 400. For those models, use `tool_choice: {"type": "auto"}` with an explicit instruction naming the tool, add `"strict": true` to the tool definition, or use structured outputs (`output_config.format`).